**Stopping resends after a gateway's own rejection**

An LLM gateway that blocks requests under its own content policy can see Claude Code resend them, first unchanged and then without `thinking` or `redacted_thinking` blocks from earlier turns, when the client doesn't recognize the `400` or `422` body. Turning off that pair of retries has a cost: a conversation that dropping the blocks would have rescued fails until a new session begins. On v2.1.334 or later, operators make the change by having developers set `CLAUDE_CODE_DISABLE_REPLAYED_THINKING_PROBE` to `1`.